Enterprise Frontier Safeguards (EFS) for your customers, which stores customers' safety data in a bucket that you or they hold, is available on five platforms, and it's in beta on each one:

- Claude API
- Amazon Bedrock (bedrock-runtime)
- Claude Platform on AWS
- Claude Models on Google Cloud (Anthropic managed)
- Claude Models on Google Cloud (Google managed)

Amazon Bedrock and the Google managed option each start from their own setup steps.